**Attaching a memory store with an access setting**

A Claude API deployment may need both a memory store defined in your repository and an access setting for it. `ant apply` (`ant` CLI 1.30.0 or later) handles this without a hard-coded ID:

```yaml
resources:
  - path: ../memory_stores/review-notes.yaml
    access: read_write
```

The `access` key survives because a relative path is allowed inside an object. Resources your files don't manage are referenced by ID instead, such as `agent_...` or `skill_...`, and remaining values like `{type: anthropic, skill_id: xlsx}` reach the API exactly as typed.